Two band files ship as starting points with Anthropic's legal-clinic plugin in the claude-for-legal repository: `CA.md`, which is fully populated, and `IL.md`, which is only a placeholder structure. Each holds, or is laid out to hold, typical deadline ranges for one jurisdiction. The right file is chosen by putting the clinic's two-letter jurisdiction code from `CLAUDE.md` into `references/plausibility-bands/{state}.md`, with federal loaded every time as well. The `deadlines` skill uses these plausibility bands for its rough check of due dates.